Once an agent in Claude Managed Agents (beta) is due to be archived, its ID is the only piece of data that the Anthropic Go SDK call has to be given. A params struct still occupies the last position, with no fields filled in. The call hands back a result together with an error to check, and its name is `client.Beta.Agents.Archive`.

```go
if _, err := client.Beta.Agents.Archive(ctx, agent.ID, anthropic.BetaAgentArchiveParams{}); err != nil {
    panic(err)
}
```